Two founders of a sheet-music practice app want users to log in with the Claude account they already have. One founder has drafted an email asking Anthropic for permission and blocked out time to wait for an answer. The other wants to invite their 30-person choir to try it first.

Both plans need adjusting. As of December 16, 2026, you could create an app for signing in with Claude, a beta feature, in the Claude Console without requesting access. The email is unnecessary.

The steps were:

1. Create the sign-in app in the Claude Console.
2. Test it with up to 10 test users.
3. Publish it for review.

The cap of 10 means the whole choir can't serve as test users, so the founders should pick a smaller group. Review comes at the publishing step and belongs in their launch schedule.